**Telling HTTP 400 errors apart in the beta Organization API**

An HTTP 400 status alone does not distinguish the seven error codes documented for the Claude API's beta Organization API, since all seven share it. The `error_code` value separates them, and it also appears inside each error's `details` object, for example `BetaInvalidTagValueErrorDetails`. Two codes concern human review (`approval_required` and `human_review_not_available`), two concern reports (`report_page_too_large` and `too_many_report_groups`), and the others are `invalid_tag_value`, `legal_attestation_required` and `organization_not_eligible`.